**Q: I maintain an internal model picker plus some admin scripts in Python. What did SDK 1.12.0 change for listing models, roles and workspaces?**

Version 1.12.0 (2026-10-07) of the Anthropic Python SDK touched all three. For models, `/v1/models` gained lifecycle stage fields and a lifecycle stage filter, and model objects gained `line`. Model capabilities added `disabled` to the thinking types, plus web search and code execution support.

For RBAC (role-based access control) roles, the release added `display_name` and deprecated `name`, so your scripts should read `display_name` instead. For workspaces, the list call gained an `include_default` parameter.